# What `retry-after` promises on a Compliance API 429

The `retry-after` response header gives a number of seconds to wait before the next request. On Claude Platform's Compliance API, what that number tells a client depends on what produced the 429.

**A floor, on two budgets.** The remote session endpoints, which cover sessions run in the cloud, carry a second request budget keyed to the parent organization, in addition to the shared limit. A refusal from it always says `retry-after: 1`. One second is the least to wait, and it is not the time at which the budget resets. The `anthropic-ratelimit-*` headers don't fill the gap, because on that response they describe the shared limit.

The parent organization's delete budget behaves similarly. It is charged, along with the shared limit, by `DELETE /v1/compliance/apps/projects/{project_id}` on a project in the new projects experience and by `DELETE /v1/compliance/apps/chats/files/{claude_file_id}` on one of that project's files. Its 429 also has a `retry-after` of `1` as a minimum. For both budgets, a repeated 429 calls for exponential backoff.

**A wait with no budget behind it.** A 429 whose `error.details.error_code` is `transcript_read_server_busy` shares the `rate_limit_error` type with rate limits, yet no budget was exceeded, shared or otherwise. It is returned only by the local session messages endpoint. Here the client follows the header each time: wait the stated seconds, resend the request unchanged (the same `page` value, or none if there was none), and do that again if the error comes back. Backoff from 1 second, doubling up to 60, is the fallback when the header is absent. Recurrence across runs is a reason to contact your Anthropic representative with the `request-id` header value.